Pedro Tabacof, Staff Machine Learning Scientist at Intercom, called the company's testing process "exhaustive" in Anthropic's Intercom case study. "Every change, from minor tweaks to major updates, is rigorously tested against our production baseline," he said. Intercom's evaluation of models looks at answer accuracy, resolution rates, customer satisfaction and response quality. Most importantly, per the case study, each model has to prove that it can deliver consistent, high-quality responses at scale.